**The `ShoppingAgent` constructor**

The constructor of `ShoppingAgent` (package `shopping_agent_runtime`, repository anthropics/commerce-agents) takes `backend`, the deployment's `StorefrontBackend`; `skills_dir`, a path to the skills directory; and `config`, a `ShoppingAgentConfig`. Two further arguments are optional: `memory_store`, a `commerce_common.memory.MemoryStore`, and `client`, which `docs/deployment.md` describes.

```python
from pathlib import Path

from shopping_agent import ShoppingAgentConfig
from shopping_agent_runtime import ShoppingAgent

agent = ShoppingAgent(
    backend=your_backend,                       # your StorefrontBackend
    skills_dir=Path("shopping-agent/skills"),
    config=ShoppingAgentConfig(brand_name="Your Store"),
    memory_store=your_store,                    # optional; a commerce_common.memory.MemoryStore
    client=your_client,                         # optional; see docs/deployment.md
)
```